An experiment flag in a running-coach app is evaluated afresh on every call. Athletes who flip between groups mid-chat get a 400 with `error_code` `thread_fingerprint_mismatch`, while everyone else is fine.

The chats run on message threads, the Claude Messages API beta (header `message-threads-2026-08-12`) that keeps the conversation on the server. Certain request fields are fixed for a thread. A top-level `cache_control` is one. On the Claude API, `fallbacks` must be sent on every request of a thread or on none, although its value may change. A flag that toggles either one between turns breaks those rules.

There are two remedies. The app can evaluate the flag once per conversation so that fixed fields stay the same from request to request. Or, when the setting must change, it can start a new thread by sending the full conversation with `"thread": {"type": "create"}`.